**Q: I've worked in the Anthropic C# SDK for a while, but this is my first subclass of `AnthropicClient`. What must it include to get through review?**

REVIEW.md in anthropics/anthropic-sdk-csharp calls a class deriving from `AnthropicClient` a platform client. Its repository-specific rules report one as Important if it lacks any of the following:

- `ShouldAutoResolveCredentials => false`
- a `WithOptions` override that returns a new instance of the same class, built with the same credentials
- `BackendAdaptationHandler` and `OpenTelemetrySource`, set in both the public constructor and the private constructor that `WithOptions` calls

Missing a single item is enough for the finding. Setting those two members in the public constructor alone, for example, doesn't satisfy the rule.